**Scheduled work and saved data after a Claude plan ends**

Two housemates are both dropping their Claude Pro plans. Leo is pausing while he travels and hopes the recurring jobs he set up will be waiting when he returns. Hana is leaving for good and would rather nothing of hers be left behind.

Both use Claude Duet, and the same rules serve them differently. After a paid Claude plan ends, Claude Duet can't be opened and its scheduled tasks are put on hold. Claude Duet data is kept, so it's there on resubscribing. Leo doesn't need to do anything to preserve his data, though his tasks stay on hold in the meantime. Hana has a deadline: if she doesn't want Anthropic to keep her Claude Duet data, she should delete it before her plan ends at the close of the current billing period.